**Q: I track only the big requirements in my bid checklist, since reviewers can let a small miss slide. Does the grant-rfp-writer skill do the same?**

It doesn't. The compliance matrix in grant-rfp-writer, a skill in Anthropic's Small Business plugin, is a checklist mapping every solicitation requirement to the part of the response that answers it. Two rows from the drafting reference's sample:

```
Req    Source        Requirement                     Answered in    Status
L-3.1  Sec L p.14    Technical approach, ≤10 pages   Vol I §2       Draft
L-4    Sec L p.16    SF-33 signed                    Vol III        Not started
```

Every row gets a status. The reference warns that a requirement with no row is the one that gets missed, and that evaluators are usually required to reject rather than allowed to overlook.